# Prompt caching duration for the Message Batches API

The Message Batches API handles Claude Messages requests asynchronously, and a batch can take longer than 5 minutes to process. That timing matters for prompt caching. For batches whose requests have shared context, consider the 1-hour cache duration, which can produce better cache hit rates.